Image Generator, the MegaScenes plugin for assembling modular pattern tiles, carries the developer tier Verified in the Claude plugin marketplace. The marketplace explains the tier in these words: "Verified plugins come from developers whose identity Anthropic has verified." The label therefore concerns the identity of the developer behind the plugin, and the listing names MegaScenes as its maker.